**New to the Claude API here. How do I tell whether Claude has finished or still wants tools run?**

Check the stop reason, the field on each response that says why Claude stopped generating. The regular tool-calling baseline in the Claude Cookbook guide on Programmatic Tool Calling (November 24, 2025), run on `claude-sonnet-4-6`, showed two values. One response stopped with `tool_use`: it held a short text block plus six tool use blocks, each requesting `get_custom_budget` for a different engineer. The next response stopped with `end_turn` and contained a single text block, Claude's final expense analysis. Text alone is therefore not a sign of completion, since the `tool_use` response also included some.